A build engineer on Linux keeps pasting PowerShell commands from Claude Code's replies into a separate terminal and copying the results back. She would like Claude to run them itself.

Claude Code has a PowerShell tool for running such commands natively, and on Linux it stays off until she opts in. The switch is the variable `CLAUDE_CODE_USE_POWERSHELL_TOOL=1`, which she can set in her environment or place in the `env` block of `settings.json`:

```json
{
  "env": {
    "CLAUDE_CODE_USE_POWERSHELL_TOOL": "1"
  }
}
```

Either location turns the tool on. Because she is on Linux, she also needs PowerShell 7 or later, with `pwsh` installed and reachable on her `PATH`. That requirement applies equally on macOS and WSL.